**Some of the move was refused**

After moving to a replacement computer, a training coordinator named Yuki loads the zip file she exported from Claude Desktop and sees "Not allowed by your organization." She relies on her scheduled tasks and wants them back.

In Claude Desktop connected to Claude for Government, this message means that her organization doesn't allow that kind of data. Skills, plugins, and scheduled tasks, for example, each import only if the organization allows that kind. If Yuki needs the data, she asks her administrator to allow it. Once that's done, she restarts Claude Desktop, imports the same zip file again, and clicks **Import as my own** when Claude Desktop asks whether the file is her own export. The zip file import adds to the data on the computer and replaces nothing.